**Claude in Chrome for audit evidence in web tools**

Claude in Chrome is the product to use when audit evidence lives in a web-based tool. If change management or incident response evidence is kept in Jira, ServiceNow, or another web tool, Claude can read it directly from the browser. A sample prompt is: "I have Jira open with our change management tickets. Pull the last 6 months of change requests and create a summary document showing we follow our change management procedure."